**File checks: uploads under Inference hooks**

File checks, in beta, add uploaded files to the content that Inference hooks send to an organization's AI security server for an allow or deny verdict. Without them, the default coverage is prompts and tool calls. The beta also covers checking the files' Microsoft Purview sensitivity labels (MIP labels). A failed file check counts toward the same circuit breaker as failed prompt and tool call checks, and a trip halts checks of every kind. Like the rest of Inference hooks, file checks require a Claude Enterprise organization.